Before approving a quarter of migration work, an engineering director named Osei asks for evidence. He has looked through the leftover files from a trial run of the Claude Code Migration Kit and wants to see what backs them up, but the folder's own README is only a few lines long.

The folder is `examples/run1-toml`, which preserves artifacts from the kit's first dogfood run, a migration of the PyPI package toml 0.10.2. The receipts behind those artifacts are kept in a different file, `RUN-NOTES.md`. The README links to it as `../../RUN-NOTES.md`, two directories up, which is the root of the anthropics/code-migration-kit-with-claude-code repository. Osei opens `RUN-NOTES.md` there and reads it alongside the run1-toml files, keeping in mind that the repository is reference code and is not actively maintained.